**Q: Searched the Claude API reference for an embeddings endpoint and came up empty. Am I missing a beta flag?**

You aren't missing a flag. Anthropic does not offer its own embedding model, so Claude Platform has none for you to switch on. Text embeddings, the numerical representations of text used to measure semantic similarity, have to come from an outside vendor.

Anthropic's embeddings guide works through one such vendor, Voyage AI by MongoDB, which has a wide variety of models and capabilities. Voyage AI serves as the example there. The same guide advises you to assess a variety of embeddings vendors and pick whichever fits your specific use case best.